A deliberate edit is a change to earlier turns, the system prompt or the tool list that a Claude API harness makes on purpose. During a preserved-thinking migration, which addresses edits that invalidate `thinking` blocks on models such as Claude Fable 5.2, someone has to separate these from accidental ones. Only the owner of the harness, the code that builds the requests, can answer which edits are deliberate, so the question is put to that person.